**I'm new to Claude Code plugins. What do I type to get the PostHog one working, and how do I log in?**

Setting up the PostHog plugin for Claude Code takes two steps. First, install it with this command:

```
claude plugin install posthog
```

Second, authenticate. The plugin uses OAuth for that, and you start it with the `/mcp` command:

```
/mcp
```

With installation and OAuth authentication done, you can try a plain-language prompt against your PostHog platform. The plugin's marketplace listing suggests "Show me my feature flags" and "Query page views by country" among its starting examples.